**Q: How many Mythos models does each platform give me for programmatic tool calling?**

Four, three, three, and zero, depending on where you call the Messages API. Programmatic tool calling is the feature where Claude calls your tools from code inside a code execution container, and Claude Mythos coverage for it breaks down like this:

- **Claude API:** four models, namely Claude Mythos 5.2, Mythos 5.1, Mythos 5, and Mythos Preview.
- **Claude Models on Google Cloud (Anthropic managed):** three models, namely Mythos 5.2, 5.1, and 5.
- **Microsoft Foundry (hosted on Anthropic):** the same three, Mythos 5.2, 5.1, and 5.
- **Claude Platform on AWS:** no Mythos model is listed.

The Claude API is therefore the one platform whose list includes Mythos Preview for this feature.